**Do I need a second database for my fraud agent's decisions, or can they go where the search data is?**

They can go in the same place. In the Claude Cookbook fraud-review example for Claude Managed Agents (published June 22, 2026), everything the agent did stays durable in the MongoDB Atlas cluster it retrieved from. That cluster answers the agent's vector, full-text, hybrid and graph queries, and it also stores the transaction records, the verdicts, the audit trail and the mandate receipts. One engine is therefore both the retrieval store and the system of record on the write side. Your application controls this store through `pymongo`. It is distinct from the memory features that Claude Managed Agents manages natively, and the two are complementary.